A serverless function at a wedding-planning platform has to copy security sign-off records into the log store with no gaps and no repeats, and its author wants a skeleton to port. For Security posture activities, the Claude Platform Compliance API Activity Feed is read with this loop, shown in pseudocode:

```text
query = activity_types[]=org_security_control_attestation_updated
      & created_at.gte={now - 4 hours}
      & order=asc
      & limit=5000
cursor = null
loop:
  if cursor is null:
    page = GET /v1/compliance/activities?{query}
  else:
    page = GET /v1/compliance/activities?{query}&after_id={cursor}
  for activity in page.data:
    if activity.id is not in stored_ids:
      store(activity)
      add activity.id to stored_ids
  if not page.has_more: break
  cursor = page.last_id
```

Each run starts with a null cursor and a window reaching 4 hours back, because these activities can become queryable late with an earlier `created_at`. The first request has no `after_id`; later ones pass the previous page's `last_id`. The `stored_ids` check skips anything saved before. The run finishes when `has_more` is false.